**Enabling worktree isolation in Claude Code**

Worktree isolation, the Claude Code mode that runs Claude in a separate git worktree under `.claude/worktrees/`, can be enabled in two ways. The first is the `-w` flag. The second is a setting in the config of a subagent, which is a specialized assistant that handles a delegated task in its own context window:

```
isolation: worktree
```

Both routes turn on the same isolation mode.